A warehouse inventory assistant calls Claude through Bedrock. Its developer collected cost-saving ideas with Anthropic's first-party Claude API in mind and has begun estimating savings for all of them.

One filter belongs ahead of that arithmetic: drop any cost lever, meaning any cost-reducing change, that the target platform doesn't support. Availability on the first-party API should not be assumed to carry over to Bedrock, Vertex, Foundry, Claude Platform on AWS, or Claude Models on Google Cloud (Anthropic managed). Per-platform availability also changes across releases, so it has to be looked up.

A lever that can't ship on the platform in use isn't worth ranking. The developer checks each idea against current availability for Bedrock and sizes only the supported ones. The rest go into the report under "skipped", each with its availability reason, so readers can see why it was set aside.